**Q: The sample response shows `user_id` and `product` on each skill row, but my results have neither. What am I missing?**

You need to group by them. In the Claude API's Get Skill Usage endpoint, the fields `product`, `rbac_group_id` and `user_id` are present only when the request grouped by that dimension with `group_by[]`:

```bash
curl -g 'https://api.anthropic.com/v1/organizations/analytics/skills?group_by[]=user_id' \
    -H 'anthropic-version: 2026-10-21' \
    -H "Authorization: Bearer $ANTHROPIC_API_KEY"
```

A fourth grouping field, `rbac_group_name`, appears alongside `rbac_group_id` when name resolution is available. It is null if the group was deleted or its name couldn't be resolved, so use `rbac_group_id` as the stable key. An unsupported grouping dimension returns 400. The endpoint requires a Claude Enterprise plan and a key with the `read:analytics` scope.